**If the API summarizes my long tool conversation, do I have to capture that summary and resend it myself?**

With the beta tool runner in Anthropic's SDKs, you don't. Under token-threshold compaction, the Claude API summarizes the conversation when it reaches a threshold that you can set, and the runner includes the summary in its later requests automatically. That is what lets a task keep going beyond the context window.

Two pieces of setup are yours. Put an entry of type `compact_20260112` in the `edits` array of the runner's `context_management` request parameter, and create the runner with the `compact-2026-01-12` beta, which the runner never adds for you. A runner configured this way can't also compact on demand.